Hand-typed dictionaries kept causing key typos in a Python service that feeds city council minutes to Claude for cited summaries. Its maintainer would prefer named types that the editor can check.

The Anthropic Python SDK provides them in `anthropic.types`. `SearchResultBlockParam` builds a `search_result` block, the content type that lets Claude cite a developer's own documents, and `TextBlockParam` builds each text item inside it. `ToolResultBlockParam` and `MessageParam` cover the tool result and the conversation list when a custom tool returns the results.

```python
from anthropic.types import (
    MessageParam,
    TextBlockParam,
    SearchResultBlockParam,
    ToolResultBlockParam,
)

minutes = SearchResultBlockParam(
    type="search_result",
    source="kb://minutes-march",
    title="March Council Minutes",
    content=[
        TextBlockParam(type="text", text="The council approved the bike lane plan.")
    ],
    citations={"enabled": True},
)
```

The `citations={"enabled": True}` argument matters, since citations are disabled by default. In the Messages API, the block can go into a tool result or directly into a user message.